Sofia's company already has four repositories on its Claude Ship page. She adds a fifth, a busy documentation site, intending only to let Claude fix pull requests there later with PR Steward. Nothing asked her any questions, yet reviews begin appearing whenever someone pushes.

That is the default when other repositories are already listed under **Organization settings > Claude Ship**. No dialog opens, and the new repository is set up for Code Review at every push. Code Review is billed, so this matters on a repository with frequent pushes. The dialog asking what Claude does appears when no repository is listed yet.

To change the behavior, Sofia can set when reviews run for the documentation repository, or turn off Code Review for it.